Getting an analytical answer out of data held in ClickHouse Cloud means running SQL against it, and Claude can do so during a conversation. The SQL that Claude runs in this setting is limited to read-only queries. This capability comes from the ClickHouse connector in the Claude marketplace, whose tool for executing queries is named as follows:

```
run_select_query
```